A product manager at a small scheduling company has already shipped a connector that lets Claude reach her service. Two competitors have done the same, and she wants to know why a user comparing the three would choose hers.

Anthropic's "The Complete Guide to Building Skills for Claude" answers this in its "Distribution and sharing" chapter. An MCP integration gives Claude access to a service, while a skill teaches Claude a workflow for using it. Anthropic argues that "Skills make your MCP integration more complete." In its view, when users compare connectors, those with skills offer a faster path to value, which gives their makers an edge over MCP-only alternatives.

For the product manager, the guide's argument points to building a skill that accompanies the existing MCP integration, so that users get both the access and the workflow.